**Q: How does an Android app handle callbacks from Zoom Virtual Agent in a WebView? What comes after that?**

A: Use `@JavascriptInterface`. The virtual-agent skill of the Zoom plugin for Claude, a partner-built plugin in Anthropic's knowledge-work-plugins GitHub repository, gives "Handle callbacks via `@JavascriptInterface`" as the fifth of seven steps in its Android WebView lifecycle. That step follows the injection of the bridge script on the `zoomCampaignSdk:ready` event.

Once callbacks are handled, the sixth step is routing: the app routes URL actions and handoff payloads. Only one step remains after that, which is closing the view and cleaning references on exit.